Two colleagues at a small logistics firm split a job. Chen writes the backend for a delivery-tracking panel that shows up in an AI chat, and Abena writes the page itself. Each has started hand-coding their half: Chen the registration plumbing, Abena the messaging between her page and the host application.

One npm package, `@modelcontextprotocol/ext-apps`, offers helpers for both halves of an MCP App, an interactive UI built on the Model Context Protocol. On the server side it helps register tools and resources. On the client side it supplies the `App` class for communication between the UI and the host.

Chen imports from the `/server` path in TypeScript:

```typescript
import {
  registerAppTool,
  registerAppResource,
  RESOURCE_MIME_TYPE,
} from "@modelcontextprotocol/ext-apps/server";
```

Abena imports from the package root:

```typescript
import { App } from "@modelcontextprotocol/ext-apps";

const app = new App({ name: "Delivery Tracker", version: "1.0.0" });
app.connect();
```